**Measuring an on-demand CLAUDE.md with `wc -m`**

`wc -m` prints a file's character count, which is the number to compare against Claude Code's per-file size limit for instruction files that load on demand. Run it in Bash or Zsh:

```bash
wc -m path/to/CLAUDE.md
```

If the count is over the limit for your session's context window, trim the file or move part of it into one or more rules files. Each rules file counts against the limit on its own.